**Q: I'm new to the Claude Agent SDK. If a task could be done several ways, does Claude just pick one, or can it check with my user first?**

It can check. When a task has multiple valid approaches and Claude needs more direction, it calls a tool named `AskUserQuestion`. An example would be asking which database a new project should use. The tool's input carries Claude's questions in multiple-choice form, each with a set of options. Your application does the rest: it shows those questions and options to the user, collects what the user picks, and returns the selections so Claude can continue. The tool is available by default, though a restricted `tools` array has to list it.